**No secret to store after the move**

A parking-garage operator's incident summarizer runs under an IAM role and has never held an API key. Planning a migration from Amazon Bedrock to Claude Platform on AWS, its developer starts designing somewhere to keep one.

That work is optional. AWS IAM with SigV4, the AWS request-signing method, is still available for authentication on Claude Platform on AWS; an API key is the alternative.

The signing details do change. The SigV4 service name becomes `aws-external-anthropic`, replacing `bedrock-mantle` or `bedrock`, and the base URL becomes `aws-external-anthropic.{region}.api.aws`. Inference and resource requests need the `anthropic-workspace-id` header. The role needs `aws-external-anthropic` actions plus `sts:GetWebIdentityToken` and `sts:TagGetWebIdentityToken`. In Python, the package is `anthropic[aws]` and the client, in beta, is `AnthropicAWS`.